**The documentation-patterns reference (plugin-dev)**

`documentation-patterns.md` is a reference file in the command-development skill of the plugin-dev plugin, kept in the GitHub repository anthropics/claude-plugins-official. Titled "Command Documentation Patterns", it collects strategies for writing Claude Code slash commands that are self-documenting and maintainable. Its stated position is that well-documented commands are easier to use, maintain and distribute. It also says the documentation belongs inside the command itself, where users and maintainers can reach it immediately.